High usage periods on the Claude API show up differently depending on how a request is made. A non-streaming request sees an HTTP 529 error. A streaming response reports the corresponding condition as an error event instead. As recorded in the evaluation set of the Claude Cookbook RAG (retrieval augmented generation) guide from July 2, 2024, the name of that event is `overloaded_error`.